**A colleague told me that zero retention under EFS means nothing is monitored anymore. Is she right?**

She isn't. Enterprise Frontier Safeguards (EFS), Anthropic's beta Zero Data Retention offering for Claude's most capable models, keeps automated safety monitoring in place, and Anthropic runs it. The flagged cases that this monitoring finds are called Safety Cases.

What changes with EFS is the human step. People at your organization review the Safety Cases instead of reviewers at Anthropic, since Anthropic Human Review is always off under EFS. Your colleague may be thinking of Legacy Zero Data Retention, a different arrangement that has no automated safety monitoring and offers only limited model and capability access.